"Quote me for a translation" is a common first message at a translation agency, sent with no languages, word count or deadline. The agency's pricing tool needs all of them, and the developer wants a sample dialogue for that moment.

The fifth sample in the Python `EXAMPLES` string of Anthropic's customer support agent guide for Claude models it. A customer asks Acme Insurance for a car insurance quote, and the assistant names no price. It asks four numbered questions instead: the vehicle's make and model, the year it was manufactured, roughly how many miles have been driven, and the primary driver's age. It then says it will use the quoting tool once it has the answers. Those questions match the required inputs of the guide's `get_quote` tool.

The agency's version:

```text
<example 5>
H: I'd like a quote for a translation.

A: Happy to help. Please tell me:
1. Which languages?
2. Approximately how many words?
3. What deadline?

Once you reply, I'll use our quoting tool.
</example 5>
```